An adjunct supervisor in Ohio, Beth, wants her students' due dates checked against typical ranges, but her state's reference table does not come with the tool. She has the court rules at hand and an afternoon free.

The `deadlines` skill in Anthropic's claude-for-legal legal-clinic plugin lays out how to build the missing plausibility band file, the table of typical ranges it uses to catch gross date errors. First, copy `references/plausibility-bands/IL.md` as a template. Next, fill in one row per deadline type the clinic sees most, giving the typical range, triggering-event handling, computation-of-time rule and a short cite, drawn from the state's rules. Then save it as `references/plausibility-bands/{state}.md`, where `{state}` is the clinic's two-letter code, and re-run `/legal-clinic:deadlines`. Until Beth does this, entries carry `warnings: no-plausibility-band`.